# Worked example: a status report from `anthropic_federation_issuers`

An engineer wants one Terraform output showing who last changed each federation issuer and whether Anthropic is still fetching its signing keys. The Anthropic Terraform provider (`anthropics/anthropic`, in public beta) supplies this through the `anthropic_federation_issuers` data source, whose read-only `items` list holds the issuers.

```hcl
data "anthropic_federation_issuers" "report" {
  max_items = 0
}

output "issuer_report" {
  value = [for i in data.anthropic_federation_issuers.report.items : {
    id         = i.id
    updated_at = i.updated_at
    updated_by = i.updated_by_actor_id
    paused_at  = i.jwks_polling_disabled_at
    polling    = i.poll_status
  }]
}
```

Setting `max_items` to 0 fetches every item, just as omitting it would. The other optional argument, `include_archived`, keeps its default of false, so archived issuers are left out.

For change history, the report pairs `updated_at` with `updated_by_actor_id`, a tagged ID beginning `user_` or `svac_`. The engineer could add `created_at`, `created_by_actor_id` and `archived_by_actor_id` for creation and archiving details.

Suppose one entry has `jwks_polling_disabled_at` set. Anthropic's JWKS (JSON Web Key Set) poller has paused polling for that issuer after repeated fetch failures. Within `poll_status`, `next_poll_at`, the next scheduled fetch, is null while polling is paused. `consecutive_failures` gives the failure count since the last success, and `last_fetched_at` shows when that last successful fetch completed.

After the upstream JWKS endpoint is repaired, the engineer sends `jwks_polling_disabled: false` via the issuer update endpoint (POST). An OAuth caller cannot send it when the issuer backs a rule with any scope besides `workspace:developer` or `workspace:inference`; a Console session is required then.